Teachers using a quiz-bank tool can halt generation mid-job, and the tool then sends an interrupt to its Claude Managed Agents (beta) session. Just after one dynamic workflow run ended, a teacher did so, the session went idle, and the tool wrongly announced that the quiz bank was ready.

An idle caused by the client's own request, such as that interrupt, doesn't count as the work being done. The rule depends on whether a run ended since the last idle that counted. If one did, the agent may still owe its turn on the run's ending notice, so the client waits for the next idle. After an interrupt, it counts only an idle that comes after its next `user.message` or `user.define_outcome`. If no run ended in that span, the client treats the idle like any other.